**Q: Am I right that Anthropic expects people outside software engineering to pick up agentic coding? Any sign of it yet?**

You're right. Anthropic's 2026 Agentic Coding Trends Report predicts that coding will democratize beyond engineering, as new form factors and interfaces open agentic coding to non-traditional developers. The fields it lists as examples are cybersecurity, operations, design and data science. As evidence that the shift is already underway, the report cites Cowork, a tool designed for non-developers to automate file and task management. By contrast, it says the earliest wave of agentic coding focused on helping professional software engineers work faster within familiar environments.